A release manager maintains an internal tool that pins its Rust dependencies and rarely updates them. One of them is Anthropic's library for calling the Claude API, and he wants to know which of its releases Anthropic stands behind when security problems come up.

The answer is in the security policy of the Anthropic SDK for Rust, the SECURITY.md file in the anthropics/anthropic-sdk-rust repository. Its supported versions table has a single row:

| Version | Supported |
| --- | --- |
| latest | Yes |

Only the latest version appears, and it is marked as supported. No older release is listed. To be on the version that the policy names as supported, the release manager needs to run the latest one. He should plan for some work when upgrading, because the README describes the SDK as a public beta and warns that there may be breaking changes that require updates to code.